# Design note: two ways for a remote server in the MCP Registry to cover several URLs

A remote Model Context Protocol (MCP) server sometimes answers at more than one address. In the MCP Registry, currently in preview, `server.json` has a separate mechanism for each of two reasons this happens.

**The URLs differ by transport.** List one `remotes` entry per transport, each at its own URL, with `type` set to `"streamable-http"` or `"sse"`:

```json
"remotes": [
  { "type": "streamable-http", "url": "https://analytics.example.com/mcp" },
  { "type": "sse", "url": "https://analytics.example.com/sse" }
]
```

Streamable HTTP is the transport that remote servers should use. The second entry is justified only for existing clients, because SSE is deprecated.

**The URLs differ by a configurable value.** For tenants or regions, write a URL template. A name in `{curly_braces}` becomes a variable that users fill in while configuring the server, so one definition serves many endpoints. With the value `us-cell1`, `https://{tenant_id}.analytics.example.com/mcp` turns into `https://us-cell1.analytics.example.com/mcp`.

Variables are declared inside the `remotes` entry, in a `variables` object whose keys are the variable names. The tenant case needs only `description` and `isRequired`:

```json
"variables": {
  "tenant_id": {
    "description": "Your tenant identifier (e.g., 'us-cell1', 'emea-cell1')",
    "isRequired": true
  }
}
```

Further properties such as `choices`, `default` and `isSecret` are also supported. For the URL `https://api.example.com/{region}/mcp`, the variable can enumerate its regions and name a default:

```json
"region": {
  "description": "Deployment region",
  "isRequired": true,
  "choices": ["us-east-1", "eu-west-1", "ap-southeast-1"],
  "default": "us-east-1"
}
```